**Q: If we run several Claude Code self-hosted runners on different hosts, how do I know which one grabbed my session? And where do I read Claude's replies?**

A: Check each runner's output. A queued session goes to the next available runner, and that runner logs the following line along with its active count and capacity:

```
Picked up session <session-id>
```

The host whose runner logged your session ID is the one that took it. To watch the session work and read Claude's replies, use claude.ai/code. Claude Code self-hosted environments, which run cloud sessions on infrastructure your organization operates, are in public beta on Team and Enterprise plans.